**Claude Haiku 5.5 sometimes accepts requests where our code altered the history. For our test suite I'd like a guaranteed rejection that tells me where the problem starts. Possible?**

Yes. Send the beta header `thinking-binding-controls-2026-08-01` and set `thinking.block_binding.prefix_mismatch_behavior` to `"error"`:

```python
thinking={
    "type": "adaptive",
    "block_binding": {"prefix_mismatch_behavior": "error"},
}
```

That fragment is the `thinking` argument in the Python SDK. With it, if a thinking block fails the prefix check (the comparison of `system`, `tools`, and earlier messages with what preceded the block originally), the Claude API rejects the request with a 400 error that names the first invalid block. The setting covers only the request that carries it, so include it on every call. Thinking must be on, because sending the setting with thinking off is itself a 400 error.